**Which identifier goes where in the EFS data controls API**

The data controls API is how a platform using Enterprise Frontier Safeguards (EFS, beta) on Google Cloud tells Anthropic which buckets and keys to use. Several similar-looking values feed into it.

| Value | Origin | Where it is used |
| --- | --- | --- |
| Calling project's number | The project that calls Claude | First argument of `update` and `retrieve` |
| Bucket name and project number | Terraform's output | `storage`, under each region |
| Cloud KMS key path | Your key project, location, key ring and key | `key_name` at registration |
| `ekey_` ID | The registration response | `cmek`, under each region |

The key path and the `ekey_` ID are different things. Registering the path in the Python SDK yields the ID, which you keep:

```python
import anthropic

client = anthropic.Anthropic()

external_key = client.organization.external_keys.create(
    display_name="efs-google-cloud-us",
    provider_config={
        "type": "gcp",
        "key_name": "projects/KEY_PROJECT_ID/locations/LOCATION/keyRings/KEY_RING/cryptoKeys/KEY",
    },
)
print(external_key.id)
```

The update takes the ID, with the region name as the dictionary key. A platform that made no key of its own omits the customer-managed encryption key (CMEK) settings, the `cmek` argument.

```python
project_number = "123456789012"

client.beta.organization.providers.google.projects.data_controls.update(
    project_number,
    cmek={
        "type": "enabled",
        "external_key_ids": {"us": "ekey_011CZkZFr7KpXc4nMgSvQh3w"},
    },
    storage={
        "type": "enabled",
        "buckets": {
            "us": {
                "project_number": "BUCKET_PROJECT_NUMBER",
                "bucket_name": "YOUR_BUCKET_US",
            },
        },
    },
)

controls = client.beta.organization.providers.google.projects.data_controls.retrieve(
    project_number
)
print(controls)
```

Saving starts Anthropic's check of every bucket and key, typically about half an hour of waiting. Keep calling `retrieve` until each one reports `active`. When a check fails, correct the problem that the response names and save the settings once more.